# True or false: five claims about MCP on the Claude API

The Claude API offers two routes to a Model Context Protocol (MCP) server. The MCP connector is a beta Messages API feature (header `mcp-client-2026-11-21`) configured through `mcp_servers`. The client-side MCP helpers are Anthropic SDK functions for applications that run their own MCP client.

**"Every Anthropic SDK has the helpers."** False. Python, TypeScript, C#, Go, Java, PHP and Ruby have them. Rust does not.

**"So a Rust program can't use MCP tools."** False. It sets the `mcp_servers` API parameter to use a remote server's tools.

**"`mcp_servers` is the right pick for any server."** False. It suits remote servers accessible by URL when tool support is all you need. Local servers, prompts, resources, or more control over the connection with the base SDK point to the helpers.

**"The helpers only handle tools."** False. Besides turning MCP tools into Claude API tools for the tool runner, they convert prompt messages to Claude API message format, and they convert a resource either to a content block or to a file object for upload.

**"The connector works with OAuth-protected servers."** True. You complete the OAuth flow before calling the API, refresh the token as needed, and pass it as `authorization_token` in the server definition, with a matching toolset in `tools`:

```json
{
  "mcp_servers": [
    {
      "type": "url",
      "url": "https://example-server.modelcontextprotocol.io/sse",
      "name": "authenticated-server",
      "authorization_token": "YOUR_ACCESS_TOKEN_HERE"
    }
  ],
  "tools": [
    {
      "type": "mcp_toolset",
      "mcp_server_name": "authenticated-server"
    }
  ]
}
```

The MCP specification's Authorization section explains the OAuth flow in detail.